**Q: How long do the evals in the Cookbook RAG notebook take? Trying to plan my afternoon.**

The two evaluations differ a lot. In the recorded Level 3 run (summary indexing plus re-ranking) of the Claude Cookbook "Retrieval augmented generation" guide from July 2, 2024, retrieval scoring covered 100 questions in about 1 minute 29 seconds, close to one per second. The end-to-end evaluation, which generates an answer and has a judge model grade it, needed roughly 5 to 6.5 seconds for each question.

Those timings were recorded with Claude 3 Haiku generating and Claude 3.5 Sonnet judging. A full run may hit rate limits depending on your usage tier, and skipping the complete end-to-end evaluation is an option if you want to conserve tokens.